Bounding screenshot history by retaining only the last N images works against prompt caching, since the request prefix then changes every turn once N is exceeded. Anthropic's computer-use-best-practices demo (anthropics/claude-quickstarts) offers that approach under the value `"simple"` but does not default to it. Its default, `"interval"`, holds the prefix unchanged for `image_prune_interval` turns at a time. A third option, `"none"`, discards no screenshots at all. The setting that chooses among the three is `image_prune_strategy`.